**Q: I'm new to running Claude on Google Cloud's Agent Platform. What do the beta "Data Controls" endpoints for user profiles actually manage?**

They manage a user profile's encryption keys and storage buckets for Claude on Google Cloud's Agent Platform. The beta Claude API does this through two controls. The `cmek` control covers customer-managed encryption keys, and the `storage` control covers customer-owned storage, meaning Cloud Storage buckets. Both controls live under one path, which accepts a GET to read them and a POST to change them:

```
/v1/user_profiles/{user_profile_id}/providers/google/data_controls
```

Keys and buckets are set for individual regions, and each region reports its own status for each of the two controls.